**Decision guide: matching a code review question to a topic in Anthropic's webinar**

Anthropic listed several lessons for "How the Claude Code team does code review," a webinar it scheduled for November 18, 2026. The table pairs four questions that a team might have with the announced topic that addresses each one. A pull request is a change proposed for merging, a diff shows what that change adds and removes, a revert undoes a merged change, and an eval is a test of a system's performance.

| The team's question | The announced topic |
|---|---|
| Can work be checked before a pull request exists? | Verification with checks Claude can run, plus a fresh-context review of the diff |
| How can AI review findings stay accurate and review rounds converge? | Tuning AI code review with CLAUDE.md and REVIEW.md |
| How can the reviewer get better over time? | Building an eval out of past incidents and reverts |
| How should human review time be tracked? | Measuring it, with revert and incident rates as the guardrail |

A team concerned with the earliest stage would look to the first row, because that verification happens while there is still no pull request. A team dissatisfied with its AI reviewer has two relevant topics: the CLAUDE.md and REVIEW.md files are the announced means of tuning it, and the eval is the announced means of improving it over time.

Incidents and reverts figure in both of the last two rows, with different jobs. Past incidents and reverts supply the material for the eval, while their rates act as the guardrail when human review time is measured.